An entry in Claude Code's `/theme` list that is marked as coming from a plugin was defined by a JSON file in that plugin. The label shown is the file's `name` value, while `base` and `overrides` set the colors of the interface. To offer one, a plugin author adds a color theme at `themes/<slug>.json`. A theme with the `dark` base and two color overrides looks like this:

```json
{"name": "Dracula", "base": "dark", "overrides": {"claude": "#bd93f9", "error": "#ff5555"}}
```